A data engineer on a MacBook works on short-lived build machines whose address changes each time. Her habit is to run a script that gets a machine, then copy the host name into a new SSH connection by hand.

Claude Desktop v3.6556.1 (2026-10-22) added a way for Code to do this: SSH connections that get their host from the user's own command. It works in the macOS and Linux apps. To set it up, she:

1. Opens her Claude Code settings and adds an entry under `sshHostCommands` with an `id`, a `name` and a `command`, where the command is her script.
2. Opens the environment menu and chooses "Create" with that entry's name.

The feature is not available in third-party deployments of Claude Desktop.